**Three protections for workflow jobs that call Claude**

In the anthropics/claude-agent-sdk-python repository, GitHub Actions jobs that call Claude run with three protections: an egress-firewall runner, a network allow list and auto permission mode. The repository's CLAUDE.md tells contributors to keep all three whenever they add or edit a workflow.

The first protection concerns where the job runs. Such a job has `runs-on: ubuntu-24.04-firewall`, a GitHub-hosted runner that filters the job's outbound (egress) network traffic. CLAUDE.md says not to move a job that calls Claude to another runner.

The second protection decides what the filter lets through. The file `.github/egress-firewall.yaml` lists the hosts these jobs may reach, in addition to any that GitHub's firewall allows by default. Its `mode: enforce` setting is what makes the firewall block everything else, so it must stay. Anyone adding a host follows the header of that file.

The third protection governs tool calls. Every step that runs the Claude Code action, whether through `uses: anthropics/claude-code-action` or through a local action with a `claude_args` input, passes `--permission-mode auto` in `claude_args`. A tool call that needs permission and that the allowed tools do not cover then runs only if Claude Code's safety review passes it. Steps should allow only the tools the job needs and keep any `--disallowedTools` list they have.

Auto mode depends on the model. CLAUDE.md specifies `claude-opus-4-6` or a newer model, because on an older one Claude Code falls back to its default permission mode.